Telling a member's own skill apart from one belonging to the organization is possible on the creation, deletion and replacement records in the Claude Compliance API's `GET /v1/compliance/activities` feed. On `claude_skill_created`, `claude_skill_deleted` and `claude_skill_replaced`, the value `"personal"`, `"organization"` or `"unspecified"` is found in the `scope` field. The same three activities can also carry an `owner_user_id` string. Either field may be missing or null, and a skill working as a plugin is logged as a `claude_plugin_*` activity rather than one of these.